Lucía maintains the hosting for a university research group. She has edited a folder of Terraform-compatible configuration files and now needs the live infrastructure to reflect her edits.

In Claude Code with the Turf plugin, the command for this is:

```
/turf:up
```

It deploys or updates the infrastructure in a configuration directory with Turf, the self-hosted infrastructure-as-code tool built on OpenTofu. The same command therefore serves a first deployment and a later change like Lucía's. It runs only when the user types `/turf:up`, so she chooses the moment.

What follows depends on the plan, the set of changes to be made. By default Claude applies a low-risk plan itself and asks her before any other plan, unless her AGENTS.md or CLAUDE.md changes that.